A freelance developer built a Model Context Protocol (MCP) client that reads one response header after a 401 Unauthorized reply and follows the address inside it to learn how to sign in. He hears that MCP added another discovery route and considers deleting that parsing code.

The code should stay. SEP-985, an MCP proposal created on 2025-07-16 that reached Final status, retained support for the `WWW-Authenticate` header as a way to locate protected resource metadata, the document that gives the authorization server's URL. The header was in the MCP spec before the proposal. Under the proposed wording, clients MUST interpret it: when it includes the `resource_metadata` parameter, the client fetches that URL. Probing `/.well-known/oauth-protected-resource` was meant for cases where the header or parameter is missing.

SEP-985 records the design as it was accepted; the current MCP specification holds the authoritative requirements.